A technical writer receives a list of proposed fixes for her documentation skill and wants to split the work: she handles the prose, and a colleague handles the scripts. She needs each item labeled by the kind of change it is.

The Post-hoc Analyzer in the skill-creator plugin, which suggests improvements for the skill that lost a blind comparison, organizes its suggestions into six categories. `instructions` covers changes to the skill's prose instructions. `tools` covers scripts, templates or utilities to add or modify. `examples` means example inputs and outputs to include, and `error_handling` is guidance for handling failures. `structure` refers to reorganizing skill content, while `references` names external docs or resources to add.

Each entry in the `improvement_suggestions` array of the output JSON carries a `category` field, such as `"category": "tools"`, so she can pass those items to her colleague.